**The Claude Java SDK rejected my structured outputs schema before sending anything. That proves the API would reject it too, doesn't it?**

Not necessarily. Two separate checks exist. Local validation runs inside the Java SDK when you call `outputConfig`, with no request sent. Remote validation runs when the Claude API receives the request. With an outdated SDK version, the local check might refuse a schema that the remote check accepts.

If you hit that kind of compatibility issue, turn the local check off. Import `com.anthropic.core.JsonSchemaLocalValidation` and pass `JsonSchemaLocalValidation.NO` as the second argument, shown here with `BookList` as the schema class:

```java
.outputConfig(BookList.class, JsonSchemaLocalValidation.NO)
```

That flag disables only the SDK's local validation. The API validates the JSON schema on receipt as well.